**Channel instructions versus Instructions in claude.ai**

**Channel instructions** is the claude.ai label for the `instructions` setting of the Claude Tag API (beta, Claude Enterprise only). It holds standing guidance that Claude reads in every session and is one of the API's six settings. **Instructions**, without the word "Channel", labels something else: a Bundle's instructions. Those are separate from the six Claude Tag settings.